Code that builds session overrides by writing `null` into every unused field will fail on the model setting in Claude Managed Agents (beta). In an `agent_with_overrides` object, `null` asks for a field to be cleared for that session, which is different from leaving it unchanged. Since no session can run without a model, clearing is refused for `model`. Dropping the key altogether lets the session inherit the agent's model. The sign of this mistake is a 400 status carrying the error `agent_model_required`.